Kenji works on a mobile game and already runs two Claude Code sessions by hand, one on the game client and one on the server. All he wants is for a discovery made in one session to reach the other without him pasting it across. He assumes this requires a full group of coordinated Claude instances with a leader.

It may not. Before setting up an agent team (the experimental, off-by-default Claude Code feature in which a lead session coordinates independent teammates), he should check two lighter options. Subagents work within a single session, which suits delegation that never leaves that session. Cross-session messaging lets Claude pass findings between separate sessions that the user runs personally, with no team formed.

Kenji starts both sessions himself and only needs findings carried between them, so cross-session messaging matches his case.